**Q: Our clinic turns over students every semester. Does the legal-clinic plugin in Claude for Legal help at both ends of the term, or only with casework?**

It covers both ends. At the start, `/legal-clinic:ramp` onboards students for the semester and includes practice exercises. At the finish, `/legal-clinic:semester-handoff` writes end-of-semester case handoff memos. The legal-clinic plugin, part of Anthropic's Claude for Legal repository, also has a command for the professor: `/legal-clinic:supervisor-review-queue` is the professor's review queue. That queue comes with a condition, since it is used if the clinic has formal supervision. Supervision style is one of the things the professor sets up in `/legal-clinic:cold-start-interview`.